**When a new scheduled task asks you to pick Local or Cloud**

Starting a scheduled task in the Claude Code Desktop app sometimes shows a menu with two choices, **Local** and **Cloud**. For a task that runs on your own machine, choose **Local**. You then give it a name no other task uses, a description, instructions and a schedule. The folder, model and permission mode are picked inside the **Instructions** box. If **Create** can't be clicked, hover over it to learn what the form still needs. This screen is the full-page form, headed either "New local scheduled task" or "New local routine".